**How to run a separate credential helper on Windows in Claude Desktop on 3P**

Claude Desktop on 3P (the desktop app in third-party mode) can get its inference credential from a helper script named in `inferenceCredentialHelper`. By default that one script runs on every platform. These steps give Windows devices their own.

1. **Name the Windows script.** Set `inferenceCredentialHelperWindows` ("Helper script (Windows)", string, since version 2.2553.0) to its full path. Windows devices then run it instead of the `inferenceCredentialHelper` script.

2. **Pass arguments if needed.** `inferenceCredentialHelperArgs` ("Helper script arguments", since 2.110.0) is a string array with one argument per entry, passed in order. Left unset, the script gets no arguments. Keep secrets out, because the diagnostic report and other processes on the device can see them.

```json
{
  "inferenceCredentialHelper": "/usr/local/bin/claude-token",
  "inferenceCredentialHelperWindows": "C:\\Tools\\claude-token.cmd",
  "inferenceCredentialHelperArgs": ["emea"]
}
```

The paths and the `emea` argument are example values.

3. **Strip the quotes in batch files.** A `.cmd` or `.bat` helper receives every argument wrapped in double quotes, so the example arrives as `"emea"`. Reading it with `%~1` removes them:

```bat
@echo off
set "REGION=%~1"
```

The rest of the script prints the credential and exits with code `0`.

4. **Choose how to deliver the keys.** These three keys are consent required, as are `inferenceCredentialHelperTtlSec`, `inferenceCredentialHelperTimeoutSec` and `inferenceCredentialHelperSilentRefreshEnabled`. Values from an MDM profile, the local configuration file or the Enterprise Admin Console need no approval. A value from a bootstrap server waits for the user's approval, except when machine-scoped device management set that server's address. The `trustBootstrapDelivery` key overrides that default.